A bookkeeper for a small landscaping business spends her mornings working through the client's books with Claude, then switches windows to retype every correction into the accounting system by hand. She wants the changes to go in from the conversation itself.

Meridian Connector for QuickBooks, a plugin listed on the Claude marketplace, is built for this. It lets a user make changes to QuickBooks Online from within Claude. According to its listing, the connector lets Claude securely read from and write to QuickBooks Online, so Claude can look at what is already in the books and also record changes there. The bookkeeper would find the plugin at claude.com/marketplace/plugins/meridian-connector-for-quickbooks and use its "Add to Claude" button.